Open-ended prompts going in and open-ended output coming back put a Claude product in a category with an extra restriction. Among companies approved to offer Enterprise Frontier Safeguards (EFS) to customers (beta), not all may offer it for this kind of product. If you don't know whether yours may, put the question to Anthropic ahead of any setup work. To confirm the category, apply the test for promptable and non-promptable offerings. A "yes" to the open-ended question makes yours a promptable offering.